**Q: I skipped the ext-apps SDK and wrote a tiny `postMessage` bridge for my MCP App widget. It shows no errors, so it must be handling everything the host sends, correct?**

A lack of errors doesn't show that. A minimal hand-written bridge silently drops requests that the host sends to the widget. Two examples are `ping`, a liveness check, and `ui/resource-teardown`, the host's request that the widget clean up before it is unmounted.

How much this matters depends on the host. claude.ai on the web sends neither request to widgets, and Claude iOS sends `ui/resource-teardown` only when the user navigates away from the conversation, so ignoring the two loses nothing on those hosts. For production, the `App` class from `@modelcontextprotocol/ext-apps` is recommended because it handles the full host request surface.